Reaching the token trigger halts a Claude API message thread request whether or not a summary gets written. In the no-summary case, none of the request is saved to the thread. That matters when the response says `stop_reason` is `"refusal"`: skip the normal after-a-refusal steps for threads, since this request left nothing stored. You can recognize the situation in threshold compaction (beta header `compact-2026-01-12`) by a `compaction` block whose `content` comes back as `null`.